**`requestTimeout` in a Claude Code plugin's `lspServers` config**

`requestTimeout` is an optional field, available on Claude Code v2.1.288 or later, in a plugin's language server config under `lspServers`. It takes a positive integer: the milliseconds to wait for the server to answer a request. The default is `60000`, so a request that the server never answers fails after 60 seconds. This config raises the limit to two minutes:

```json
"go": {
  "command": "gopls",
  "extensionToLanguage": { ".go": "go" },
  "requestTimeout": 120000
}
```